Before touching the encryption setup, a developer of a trail-map description service hunts for the place to turn on data keeping. His Claude Platform organization retains no prompts or responses, and he assumes that this must be handled as a separate job before his own key can go on.

It is part of the key setup itself. In a legacy zero data retention (Legacy ZDR) organization, he begins by choosing his setup page for customer-managed encryption keys (CMEK). That page's attach step covers three actions:

1. Switch the workspace to **Standard data retention** (30 days).
2. Attach the key.
3. Accept the data retention terms.

He should be sure about the workspace before this step, since its retention can't be turned off once the key is attached. His organization's other workspaces keep Legacy ZDR.